# Code review: request bodies for Set Spend Limit

A teammate at a Claude Enterprise organization billed in USD submitted two bodies for `POST /v1/organizations/spend_limits`, the Set Spend Limit method in the Claude API's beta organization API.

**Body 1, described as "a $500 monthly cap"**

```json
{"amount": "500", "scope": {"type": "user", "user_id": "user_01WxYzAbCdEfGhJkMnPqRsTu"}, "period": "monthly"}
```

The unit is wrong. `amount` counts minor units of the organization's billing currency, which means cents for USD, so `"500"` is $5.00. The value must be a non-negative integer decimal string, and $500.00 is written `"50000"`. If the mistaken body was already sent, resending it with the corrected amount repairs it. The method upserts on (scope, period), so a second request for the same member and `"monthly"` overwrites the first limit in place.

**Body 2, described as "remove every cap for this member"**

```json
{"amount": null, "scope": {"type": "user", "user_id": "user_01WxYzAbCdEfGhJkMnPqRsTu"}, "period": "daily"}
```

The description overstates the effect. A `null` amount records an explicit no-limit override for the named scope and the named `period` only. Each period resolves independently, so a weekly or monthly cap on this member still applies. The optional `period` parameter has three values, `"daily"`, `"weekly"` and `"monthly"`, and this body addresses just the first.

**Note on reuse**

Neither the `null` amount nor the daily period carries over to a Claude Console organization. Its `organization` and `workspace` limits are monthly and always carry an amount, and setting them through the API is in an early access preview.